Suppose a longtime contributor is appointed to speak for the Claude Code Action community at a developer meetup in a rented hall, far from GitHub. Do the project's behavior rules still bind him on stage?

They do. The Code of Conduct in Anthropic's anthropics/claude-code-action repository applies within all community spaces, and it also applies when an individual is officially representing the community in public spaces. Acting as an appointed representative at an online or offline event is one of the three examples of representation that the code gives. The other two are using an official e-mail address and posting via an official social media account. The meetup is an offline event and he was appointed, so the code covers his conduct there just as it covers his comments inside community spaces.